Canva's engineers use Claude for code generation, one of the key use cases that Anthropic's customer story about the design and collaboration platform describes. The story reports that these engineers provide "overwhelming feedback about Claude's excellent capabilities" in writing and optimizing code. It also lists boosted engineering productivity among the things Canva gets from using Claude.